**Letting Claude call your APIs with tokens you issue**

Suppose your organization already issues access tokens for its APIs through its own OAuth 2.0 authorization server, and you want Claude to obtain them there too. Claude can trade a short-lived identity token for one of those access tokens and send it on its API calls. In Claude Tag, this exchange is set up through federated agent access, as a connection of the type the console labels **Authorization server**.